The Claude session ID is deliberately part of the text signed for `linear_route_sig`, the HMAC that the Linear × Claude Managed Agents bridge quickstart in anthropics/claude-quickstarts stores in session metadata. The route itself is the pair `linear_session_id` and `linear_org_id`. Metadata can be read by the same people who are able to forge it, so a signature covering only that route could be lifted from one session and placed on another. Signing the Claude session ID as well binds the signature to a single session.